# Lab exercise: create two sessions and compare them

**Goal.** See the difference between creating a Claude Managed Agents session and starting its work. The lab uses the Python SDK and the beta feature (beta header `managed-agents-2026-04-01`). Most of this code needs changes on Amazon Bedrock.

**Before you begin.** Create an agent and an environment first, because they are separate resources that a session only references. The session is one instance of the agent inside the environment, and it keeps the conversation history across interactions.

**Part 1.** Create a plain session.

```python
session = client.beta.sessions.create(
    agent=agent.id,
    environment_id=environment.id,
)
```

You have finished only the first of two lifecycle steps. The agent begins working after the second step, when you send the session a user event.

**Part 2.** Create a seeded session. `initial_events` is an optional array of events delivered at creation.

```python
seeded_session = client.beta.sessions.create(
    agent=agent.id,
    environment_id=environment.id,
    initial_events=[
        {
            "type": "user.message",
            "content": [{"type": "text", "text": "Count the files in the working directory."}],
        },
    ],
)
```

One event is enough to start the agent loop in this same call, and the session is created with status `running`. The array holds up to 50 events, processed in order. If you replace it with `[]`, you repeat Part 1, since an empty list equals omitting the field.

**Part 3.** Look for your message. The create response does not echo `initial_events`, so read the session's event list.

```python
for event in client.beta.sessions.events.list(seeded_session.id):
    if event.type == "user.message":
        for block in event.content:
            if block.type == "text":
                print(block.text)
```

**Expected result.** The loop prints the sentence you seeded in Part 2.